# Before and after: behavior that changed in Claude Code 2.1.49 to 2.1.68

Several releases of Anthropic's Claude Code replaced an existing behavior instead of adding a new feature. The table sets the old and new states side by side.

| Area | Before | After | Version |
|---|---|---|---|
| Persisting tool results to disk | Results larger than 100K characters | Results larger than 50K characters | 2.1.51 |
| BashTool login shell (`-l` flag) | Skipping required `CLAUDE_BASH_NO_LOGIN=true` | Skipped by default when a shell snapshot is available | 2.1.51 |
| "Always allow" prefix suggestions | A compound command treated as one | Prefixes computed per subcommand | 2.1.59 |
| 1M-context Sonnet on the Max plan | Sonnet 4.5 | Sonnet 4.6 | 2.1.49 |
| Opus 4 and 4.1 on the first-party API | Available in Claude Code | Removed | 2.1.68 |

The changelog gives reasons for the first two rows. Lowering the disk threshold reduces context window usage and improves conversation longevity, and skipping the login shell improves command execution performance.

A compound command chains several commands on one line. The changelog's example for the prefix change is `cd /tmp && git fetch && git push`.

On models, the 2.1.49 notes said that Sonnet 4.5 with 1M context was being removed from the Max plan in favor of Sonnet 4.6, which now had 1M context, and they asked users to switch in `/model`. The 2.1.68 removal needed no manual switch, because users with Opus 4 or Opus 4.1 pinned were automatically moved to Opus 4.6.